**Setting a plugin's release number and pre-install summary**

Before installing a Claude plugin, people read a summary of it, and they also see a release number. The summary comes from the `description` field. The number comes from `version`, which an author increases each time a release ships. Both belong in the manifest, a file created at `.claude-plugin/plugin.json` and read by all Claude surfaces as well as Anthropic's directory.

```json
{
  "name": "expense-reports",
  "displayName": "Expense Reports",
  "version": "1.0.0",
  "description": "File, track, and approve expense reports from a conversation, using your finance system's connector and your company's approval rules.",
  "author": { "name": "Example Corp", "url": "https://example.com" },
  "license": "MIT"
}
```